A founder of a language-tutoring startup used to read user feedback each morning and adjust course by lunch. With launches planned in several new countries, he can no longer keep up, and he asks what should replace his gut feel. Anthropic's Founder's Playbook, a guide to building an AI-native startup, describes this point as the Scale stage: going from thousands of users to millions, and from one market to many. At every earlier stage, the guide says, founders could feel their way through growth by staying close to users and steering with data from tight feedback loops plus founder instinct. At Scale the goal changes to systematic growth that is sustained by mature organizational operations. Technical infrastructure keeps scaling, and that work is now joined by scaling the organization itself and maturing it into a business.